A founder of a small coffee roastery has picked a name for a new cold-brew line and asks her company's lawyer a plain question: what do we do now? The lawyer runs `/ip-legal:clearance`, the trademark first-pass skill in the ip-legal (IP Counsel) plugin of Anthropic's claude-for-legal GitHub repository. The skill tells Claude to end every clearance output with concrete recommended next steps, sorted by what the triage found. There is a bucket for knockout issues (intrinsic bars such as a generic or descriptive name), one for similar marks found in the databases searched, one for no similar marks when no database search ran, and one for similar marks whose senior mark is weak, old, in a different class or abandoned. A fifth step always applies: a full clearance opinion from registered trademark counsel. The skill never concludes that a mark is clear.